Claude Mythos Preview was the model behind 271 additional fixes that Mozilla shipped in its April release, following the March 2026 fixes for vulnerabilities found by Claude Opus 4.6. Anthropic reports that the April count was more than 20 times Mozilla's monthly average. In Mozilla's review process, the model expands what gets reviewed and humans decide what gets patched. Bobby Holley, CTO of Firefox, said, "Defenders finally have a chance to win, decisively."